A print shop runs its job-costing agent in a `self_hosted` environment on Claude Managed Agents, with its own worker executing file and bash tools. The agent needs paper prices from a wholesaler's keyed API, and the developer is sketching a public relay server to hold the key.

No relay is needed. Vaults, the managed credential store, don't yet support `environment_variable` credentials in self-hosted sandboxes, and the fallback whenever vault credentials don't fit is a custom tool, which your own application executes.

1. Register a custom tool for the price lookup.
2. The agent emits an `agent.custom_tool_use` event, and the orchestrator reads its `evaluated_permission`.
3. If the call is allowed, the orchestrator, which already holds the key, calls the wholesaler.
4. It returns `user.custom_tool_result` over the same authenticated event stream.

Nothing is exposed as a public endpoint, and the sandbox never sees the key.